Gap analysis, in the compliance-tracking skill of Anthropic's Operations plugin (GitHub repository anthropics/knowledge-work-plugins), is the component that sets requirements against the current state. From that comparison it yields a prioritized remediation plan and a timeline to compliance. Gap analyses are also one of the four kinds of output that the skill tells Claude to produce.